# Worked Example: Scopes for a Zoom Revenue Accelerator Review Tool

Suppose a developer is building a tool that loads recordings into Zoom Revenue Accelerator, shows the analysis and lets reviewers manage comments. The scopes below come from the granular OAuth scopes reference in the Zoom plugin, a partner-built Claude plugin in Anthropic's knowledge-work-plugins repository. Each one is also listed in an `:admin` form.

**Loading.** The tool uploads a file and then adds a conversation. "Upload IQ file", "Upload iq multipart file" and "Initiate and complete a multipart upload" all map to `zra:write:file`. Adding the conversation maps to `zra:write:conversation`, whether it is added by file ID or download URL, or by meeting record URL or meeting UUID.

**Browsing.** A list view needs `zra:read:list_conversations`, and a detail view showing conversation information needs `zra:read:conversations`.

**Analysis.** Content analysis maps to `zra:read:conversation_analysis`, scorecards to `zra:read:conversation_scorecards`, and conversation interactions to `zra:read:conversation_participants`.

**Comments.** Reading them takes `zra:read:list_conversation_comments`, editing takes `zra:update:conversation_comment`, and deleting takes `zra:delete:conversation_comment`.

The unsuffixed set for these features is:

```
zra:write:file
zra:write:conversation
zra:read:list_conversations
zra:read:conversations
zra:read:conversation_analysis
zra:read:conversation_scorecards
zra:read:conversation_participants
zra:read:list_conversation_comments
zra:update:conversation_comment
zra:delete:conversation_comment
```

If the tool later gains housekeeping features, two more scopes apply. Deleting a conversation by its ID maps to `zra:delete:conversations`, and changing a conversation's host ID to a new one maps to `zra:update:conversation_host`.